# Test plan: rejected messages in an async tools session

A chat backend forwards user text to Claude Managed Agents (beta, header `managed-agents-2026-04-01`) as `user.message` events, in sessions created with async tools. The four cases below check how the backend reacts when the API rejects such an event. They are known causes of rejection rather than a complete list.

| Case | Setup | Expected status | Expected backend behavior |
| --- | --- | --- | --- |
| Mixed events | The session is at `requires_action`, and one request carries the message plus a `user.interrupt` or `user.define_outcome` event | 400 | Sends the interrupt in a request of its own, and answers the calls before defining an outcome |
| Budget reached | The session has spent up to its budget | 400 | Asks an operator to raise or remove the budget |
| Wrong credential | The request uses a credential issued by Anthropic to the agent's environment or limited to one session | 403 or 400 | Routes the message through the application instead |
| Geography blocked | The workspace doesn't allow the session's inference geography | 400 | Asks an operator to allow the geography again |

**Notes for whoever writes the assertions**

- The mixed-events rejection is tied to the `requires_action` state, in which calls still need the application's answers. The test must put the session in that state first.
- The credential assertion accepts both statuses.
- Any budget fixture is expressed in cents: "500" means $5.
- The geography case needs two extra checks. An answer to a call might fail with the same error, so the backend's answer path must handle it. Interrupting the agent remains possible while the geography is blocked, so the backend should keep its interrupt path enabled.